`max_content_tokens` is a parameter of the web fetch tool on the Claude API that sets a limit on fetched content. It protects against inadvertently fetching something large that would consume excessive tokens. Because web fetch is billed only through the standard token costs of content that enters the conversation context, the limit is also a cost control. Choose its value according to your use case and budget.